**Decision guide: which streaming settings does your Claude request need?**

With the Anthropic Python SDK, `client.messages.stream` handles plain text, tool use and thinking. What you want to show determines the parameters and the loop.

*You offer a tool and want to print Claude's text.* Supply `tools`, where every entry has `name`, `description` and `input_schema`, and iterate over `text_stream`:

```python
tools = [{
    "name": "get_weather",
    "description": "Get the current weather in a given location",
    "input_schema": {
        "type": "object",
        "properties": {"location": {"type": "string"}},
        "required": ["location"],
    },
}]

with client.messages.stream(
    model="claude-opus-5",
    max_tokens=1024,
    tools=tools,
    tool_choice={"type": "any"},
    messages=[{"role": "user", "content": "What is the weather like in San Francisco?"}],
) as stream:
    for text in stream.text_stream:
        print(text, end="", flush=True)
```

*You want fine-grained streaming of a tool's parameter values.* The Messages API supports it through `eager_input_streaming`. You make this decision for each tool individually.

*You want reasoning text.* Pass `thinking={"type": "adaptive", "display": "summarized"}`, for example with `claude-opus-5-6` and `max_tokens=20000`. Adaptive thinking lets Claude determine whether to think. The `display` value matters because many models leave out the summary by default, including Claude 4.7 and later models and Claude Mythos Preview.

*You want reasoning and answer in one loop.* Iterate with `for event in stream:` and select events where `event.type == "content_block_delta"`. When `event.delta.type` is `"thinking_delta"`, print `event.delta.thinking`. When it is `"text_delta"`, print `event.delta.text`.